**Q: Good news, I think! The MCP tunnel we archived still shows up when I filter by All in the Claude Console. So if I restart our tunnel stack with the old token, we're back in business?**

Unfortunately not. The **All** and **Archived** filters keep archived tunnels visible, but being listed doesn't make a tunnel usable. Archiving an MCP tunnel on Claude Platform is permanent, and yours stopped accepting connections the moment it was archived. Restarting the tunnel stack, the software that runs inside your network and dials in with the tunnel token, won't change that.

To reach your private MCP servers again, have an organization admin click **New tunnel**. The new tunnel needs a registered CA certificate and a stack running with its token. MCP tunnels are in research preview.